**Q: What's the recommended way to automate `agentpolicy promote` and `shrink`? Nightly cron?**

Not with `--apply`. The README of the openshell-policy quickstart in anthropics/claude-quickstarts says: "Neither command belongs on a schedule with `--apply`." The two commands produce diffs of a profile's `policy.yaml`, the network access that each session of one kind of agent starts with. `agentpolicy promote` prints the grants that sessions were given and then used, and `agentpolicy shrink` prints the starting grants that no session used in its window. The README offers two ways to run them: by hand, or through a job that opens a pull request with the diff.